A regional brewery is adding an order-taking agent for the bars it supplies. The agent needs a credential for the distributor's MCP server. The brewery's single operations engineer runs everything on Azure and doesn't want a second place to look after secrets.

Self-hosted Claude Managed Agents can use the store she already has. The credentials that agents use from a vault, called vault credentials, can be kept by the server in one of four secret managers:

* Azure Key Vault
* AWS Secrets Manager
* Google Cloud Secret Manager
* HashiCorp Vault

For the brewery, Azure Key Vault is the match. One limit remains whichever manager holds the secret: if an MCP server repeats a vault secret in a tool result, the server doesn't remove it, even when it's a simple echo.